The README for Anthropic's Claude for Financial Advisors plugin noted that some partners also offer plugins of their own, separate from the Anthropic bundle of skills and connectors. It said that BlackRock was launching one for Advisor Center. That plugin was described as joining existing plugins from two other companies, S&P Global and LSEG.